**Pointing Claude Code at a custom Bedrock endpoint or gateway**

When Amazon Bedrock traffic from Claude Code has to go to a gateway or a custom endpoint, you can replace the endpoint URL with your own. The override is optional and takes a URL such as the one in this PowerShell example:

```powershell
$env:ANTHROPIC_BEDROCK_BASE_URL = "https://bedrock-runtime.us-east-1.amazonaws.com"
```

Bash and Zsh users set the same value with `export`. The environment variable to remember for the endpoint override is `ANTHROPIC_BEDROCK_BASE_URL`.